While reviewing outbound traffic, a network engineer at a port authority wants to know where Claude Desktop gets its list of model names and descriptions. Her older notes say `downloads.claude.ai`, and she needs to know whether that still holds under Claude for Government.

Release 2026.09.15.1 changed it. The list is Anthropic's published model catalog, which holds model names, descriptions and effort options. Starting with the first Claude Desktop release that supports the setting, the app asks the agency's Claude for Government host for the catalog instead of `downloads.claude.ai`. When the host has no copy, the app keeps using the catalog that it already has.

Her notes therefore depend on the app version: the new route applies only to machines running a Claude Desktop release that supports the setting.